Automated systems at Anthropic, such as safety classifiers and abuse-detection pipelines, process content without creating `anthropic_access` events, the Access Transparency records of human views on Claude Platform. There is a single event that automation can set off. If automated processing initiates preservation of content, Access Transparency does record it. That record, tied to CMEK (customer-managed encryption key) content preservation, is named `cmek_preserve`.